**Choosing the right way to extend Claude Code**

Tomasz runs developer tooling at an agency and has three requests on his desk. One colleague wants Claude Code to have extra instructions and a command for release preparation. Another wants a long investigation kept apart from the main conversation. A third copies the same customizations into every client project by hand.

Tomasz already knows hooks, the shell commands Claude Code runs at fixed lifecycle points, but each request fits a different extension. Skills give Claude additional instructions and executable commands, which covers the release preparation. Subagents run tasks in isolated contexts, so they suit the investigation. Plugins package extensions for sharing across projects, and they replace the manual copying. Hooks remain the choice when an action must always happen at a certain moment.